Skills for a Claude Managed Agents agent on Amazon Bedrock are specified as folders, up to 20 of them. A returned agent shows one such folder as `{"path": "/workspace/skills", "type": "sandbox_path"}`. When an update sends a new set of folders, that set replaces the earlier one completely, so folders that should stay must be included again. Sending `[]` or null removes them all, whereas leaving the field out keeps them. The beta Update Agent endpoint calls this field `skills`.